After a token refresh yields a new OAuth access token, expiry and refresh token for an MCP server, those values can be written onto the existing credential in a Claude Managed Agents (beta) vault. Build an `auth` array that repeats `'type' => 'mcp_oauth'` and nests the new refresh token under `refresh`. Then pass it, with the credential ID as the first argument and the vault ID as `vaultID`, to the PHP SDK's `vaults->credentials->update` method.

```php
$auth = [
    'type' => 'mcp_oauth',
    'access_token' => 'xoxp-new-...',
    'expires_at' => '2026-05-15T00:00:00Z',
    'refresh' => ['refresh_token' => 'xoxe-1-new-...'],
];

$client->beta->vaults->credentials->update($credential->id, vaultID: $vault->id, auth: $auth);
```